# Comparing the Parts of a `research-start` Roadmap

The `research-start` skill, part of the legal-clinic plugin in Anthropic's anthropics/claude-for-legal repository, has Claude assemble a research roadmap for law clinic students from several kinds of lead. Each kind comes with its own caution.

| Part | What Claude provides | Caution |
|---|---|---|
| Seed documents (files the supervising attorney uploaded) | A "Seed documents to read first" block at the top, drawn from items under `## Seed documents` in the plugin's CLAUDE.md whose purpose or filename fits the research area | First lead only; the other parts are still needed |
| Statutes | Statutes likely to be relevant | Marked UNVERIFIED; likely, not confirmed; confirm each citation is current and correct, since codes get renumbered |
| Regulatory and administrative sources | Agency regulations in the CFR, agency guidance or policy manuals | Included where applicable, immigration especially |
| Secondary sources | State practice guides, CLE materials, law review notes on contested issues | For framework before primary sources; not to cite |
| Search terms | Queries for Westlaw or whatever the clinic uses | Starting queries, refined from results |

Some details sit behind the table. Each seed document entry gives the file's name, its relevance to the question, and what it likely covers as against what still requires outside research. On administrative material, the skill observes that guidance and policy manuals are often more current than regulations, and for immigration it names the USCIS Policy Manual and BIA precedent decisions.

The two example queries, written for a habitability question about heat, differ in syntax by tool:

- Westlaw: `"warranty of habitability" /s heat! & [State]`
- CourtListener: `implied warranty of habitability AND (heat OR heater) AND [State]`